**My loop over Claude Platform user profiles quits as soon as a page comes back with fewer items than `limit`. That's the standard end-of-list signal, right?**

Not for this list. A user profiles list response can contain fewer than `limit` profiles, or none at all, while more pages remain. A short or empty page therefore doesn't tell you that the list is finished.

Change the stop condition to check `next_page`, and keep requesting pages until its value is `null`. This matters when you list with `enforcement_status[]=restricted` and `enforcement_status[]=banned` to find end customers whom Anthropic has restricted or banned: a loop that exits on a short page could miss profiles on later pages.